An equipment maintenance app covers 35 machine types, each with its own folder of repair procedures. The developer intends to attach all 35 folders to every request. One folder, full of diagrams, measures 45 MB on disk but zips down to 22 MB.

Both plans run into limits for Agent Skills, the folders of instructions, scripts and resources used through the Claude API. One Messages API request can include at most 20 Skills in its `container` parameter, so the app has to choose a subset per request, for example the machines installed at the technician's site.

The maximum Skill upload size is 30 MB, counting all files combined and measured uncompressed. The 22 MB zip therefore does not help, because the 45 MB uncompressed total is the figure that counts. The developer needs to trim that folder until its uncompressed contents are under 30 MB.